**I added a batch of plugins from a marketplace archive in Claude for Government and assumed they'd land on everyone's desktop. Nobody has them. Why?**

Plugins that come from a marketplace archive (one ZIP containing several plugins) begin with the **Members choose** install behavior. Under that setting, the plugins are offered to members, and each person installs them from their organization's plugins in Claude Desktop.

If you want one of them installed for every member with no action on their part, go to the **Plugins** card under **Settings > Config**, change that plugin's row to **Auto-install**, and save the change.